**Q: Nobody can answer a prompt inside our CI runner. Where does approval come from if the pipeline runs `ant apply`?**

From the merge. With the Anthropic CLI (`ant` 2.18.0 or later), pull requests only preview changes to your Claude Managed Agents resources, and the real apply runs only on a push to the default branch:

```sh
ant apply --dry-run agents environments   # pull requests
ant apply --yes agents environments       # push to the default branch only
```

Afterwards, commit `claude-lock.json`, the file that records resource IDs. Run both commands from the directory that holds it, normally the repo root. List the resource directories your project has rather than `.`, since walking `.` also applies look-alike files elsewhere in the repo.